A support request may be what it costs to fix one hasty answer while applying for Enterprise Frontier Safeguards (beta). When you link a cloud account in the application, Anthropic's Verification Portal, the site for applying to programs, can ask what that account is for. Check with whoever runs the account before you respond to this question, which offers two answers: internal use and customer use.